**`cursor: null` in an `events/poll` response (MCP Events)**

`cursor: null` has its own meaning in a response, apart from its "start from now" meaning in a request. Under the MCP Events extension as accepted in SEP-3415 (Final, created 2026-10-05), a server MAY return `cursor: null` from `events/poll` when the event type does not support replay. The client then has no position to persist, and it always polls that subscription with `null`.